**My manager thinks Claude's image reading is still a preview feature on the third-party clouds. Is it?**

No. Vision, which is Claude's image input capability, has stable status on all seven supported platforms:

1. Claude API
2. Claude Platform on AWS
3. Amazon Bedrock
4. Amazon Bedrock (bedrock-runtime)
5. Claude Models on Google Cloud (Anthropic managed)
6. Claude Models on Google Cloud (Google managed)
7. Microsoft Foundry

Stable status doesn't make the rules identical across them. Both Bedrock platforms and the Google-managed offering accept only base64-encoded images and have a lower request size limit. Messages API requests on the two Bedrock platforms are also capped at 5 MB per base64-encoded image.